# Change request: new signing key for a SPIRE OIDC discovery provider

**Background.** Workloads in this example reach the Claude API through Workload Identity Federation, exchanging JWTs from a team-operated SPIRE OIDC discovery provider for short-lived Anthropic tokens. The issuer is registered in `discovery` mode, so Anthropic fetches and caches its JWKS, the published set of verification keys.

**Why this needs a plan.** Managed identity providers typically publish keys ahead of first use on their own. A team running its own issuer has to confirm that its rotation policy does so. This applies equally to a self-managed Kubernetes cluster or an Okta custom authorization server with a configured rotation schedule.

**Steps.**

1. Add the new public key to the JWKS.
2. Verify reachability: fetch `<jwks.discovery_base or issuer_url>/.well-known/openid-configuration` over public HTTPS on port 443 and confirm that `jwks_uri` resolves.
3. Wait at least 15 minutes.
4. Start signing tokens with the new key.
5. Remove the old key only after every token it signed has expired.

**Risk if the wait is skipped.** Tokens signed with the new key might be rejected with a signature error for up to 1 minute while Anthropic's cache refreshes. An `explicit_url` issuer has the same window.

**Adapting this plan to other modes.** For `explicit_url`, step 2 becomes a direct fetch of the JWKS URL. For `inline`, Anthropic fetches nothing and no refresh occurs, so all exchanges fail after rotation until the issuer configuration receives the new JWKS. The equivalent check there is whether the signing key has rotated since the keys were registered.